# Questions and answers on shortages in StockPilot's reorder policy

StockPilot is the workshop inventory agent in Anthropic's `anthropics/cwc-workshops` repository, and its reorder-policy skill instructs Claude on restocking SKUs (product items).

**Which SKU gets attention first when many are at risk?**
A stockout does. Any SKU with `on_hand = 0` at any warehouse is in the top tier of five. The second tier holds SKUs with `days_of_cover < lead_time_days`, which will run out before a purchase order arrives and are to be expedited or transferred. Top-100 sellers below reorder point are third, all other SKUs below reorder point are fourth, and those merely trending toward reorder are fifth and receive a note without action. Inside a tier, the SKU with the fewest days of cover goes first.

**When is stock moved between warehouses?**
The question arises when one warehouse is low and another has surplus. A transfer is chosen when the quantity is roughly 200 units or fewer, the surplus warehouse has over 30 days of cover for itself, and the transfer time of 3–5 days beats the best supplier lead time. By default the stock comes from WH-CENTRAL.

**When is a supplier order preferred?**
The skill says to reorder if no warehouse has surplus, if the quantity is large, or if the supplier's lead time is comparable to the transfer's.

**Can the two be combined?**
Yes, for a shortage that is both urgent and large. Claude transfers a bridge quantity immediately and orders the rest. In every case it has to say which path it chose and why.

**What if the list is too long for one pass?**
Claude reports how many SKUs it handled and how many remain, then lists the remaining SKU IDs for the next run to pick up.